**How to get Claude for Government usage and cost data into your own tools**

Claude for Government can supply its usage and cost figures to outside tools through the Analytics API. Anthropic announced this in the Claude changelog on Dec 17, 2026, with the API in beta. The steps below cover turning it on and a related key that is available to some customers with several organizations in one tenant.

1. **Have an admin do the setup.** Enabling the Analytics API is an admin action.

2. **Go to Settings > Config.** That is the location where the admin turns the Analytics API on.

3. **Use the usage and cost endpoints.** The endpoints offered in Claude for Government are the same usage and cost endpoints found in Claude Enterprise.

4. **Check whether you need to read across organizations.** Tenant admins at eligible customers can create one tenant usage key. This key is able to read analytics across the organizations in their tenant.

Three conditions apply along the way. The Analytics API is a beta feature. The tenant usage key is in beta as well. Creating the key is open only to tenant admins, and only at customers that are eligible, so not every Claude for Government customer has that option.

To keep the two actions apart: an admin switches on the Analytics API under Settings > Config, while a tenant admin at an eligible customer creates the single tenant usage key that covers the tenant's organizations.